**Q: Requests to our document Agent Skill come in two flavors. What should step 1 of the procedure be?**

Make step 1 a classification. In an Agent Skill (instructions in a `SKILL.md` file that Claude reads when they become relevant), this is called the conditional workflow pattern, and it guides Claude through a decision point. The first step determines which kind of task has arrived, and each possible answer points to a named workflow further down:

```markdown
1. Determine the modification type:

   **Creating new content?** → Follow "Creation workflow" below
   **Editing existing content?** → Follow "Editing workflow" below
```

After that routing step, write out each branch under the name you used in the arrow line, so "Creation workflow" and "Editing workflow" each get their own list of actions.